Before writing any code, Lena, a new helpdesk lead at a manufacturing firm, wants to see her company's Claude Enterprise access groups from a terminal. She has an API key stored in an environment variable but does not know where it goes in the request.

The Claude API's List RBAC Groups endpoint answers this with a single curl command. It is a beta organization endpoint, and the RBAC Groups API works only for Claude Enterprise organizations. The key travels in the `Authorization` header as a Bearer token, meaning the word `Bearer` followed by the key:

```bash
curl https://api.anthropic.com/v1/organizations/rbac_groups \
    -H 'anthropic-version: 2026-10-21' \
    -H "Authorization: Bearer $ANTHROPIC_API_KEY"
```

The command sends a `GET` to `/v1/organizations/rbac_groups`. The double quotes around the `Authorization` header let her shell substitute the value of `ANTHROPIC_API_KEY`.